Scannability is the goal for a Slack channel summary, and short bullet points grouped by topic are the way Claude is told to reach it. Where it is relevant, as with a decision or an action item, the summary should also say who said what. Both instructions appear in step 5 of `summarize-channel`, a command of the partner-built Slack plugin in Anthropic's anthropics/knowledge-work-plugins repository.